A publishing house has an approvals dashboard where each request row carries an identifier such as `user_01AbCdEfGhIjKlMnOpQrSt`. Reviewers want to click a row and see whose Claude Enterprise (claude.ai) account it is, but the page currently loads the entire staff list to find one person.

When the ID is already known, the Claude Admin API's `GET /v1/organizations/users/{user_id}` returns just that member. It requires an Enterprise Admin API key with the `read:members` scope. The Python SDK method is `retrieve`:

```python
client = anthropic.Anthropic()

user = client.organization.users.retrieve("user_01AbCdEfGhIjKlMnOpQrSt")

print(f"id: {user.id}")
print(f"email: {user.email}")
print(f"role: {user.role}")
```

The dashboard can show the returned email address and organization role beside the request.